**When a plain bearer token is not enough**

Farid is integrating with a partner's MCP (Model Context Protocol) server that expects tokens to arrive with proofs tying them to the sender. He is testing it by URL and has no saved catalog entry for it.

The MCP Inspector CLI flag `--dpop` sender-constrains the server's tokens with DPoP (RFC 9449) for that one run. For an ad-hoc `--server-url`, it is the only way to turn DPoP on. A server saved in the Inspector's catalog with `oauth.dpop` gets that setting applied on its own.

The CLI refuses `--dpop` together with `--use-stored-auth`, since that flag injects a plain bearer token. To present a stored token with proofs, Farid pairs `--dpop` with `--stored-auth-only`:

```bash
mcp-inspector --cli --server-url https://api.example.com/mcp --transport http \
  --stored-auth-only --dpop --method tools/list
```